A developer who has just begun maintaining an agent training repository notices two functions with nearly the same name doing similar work. Her instinct is to merge them and delete the duplicate.

In the Claude Agent SDK workshop (anthropics/agent-sdk-workshop, Python SDK), that duplication is intentional and should stay. Both functions implement the same options-building pattern for different purposes.

`build_options()` in `01-guided-demo/agent.py` is meant to be read. It has minimal abstraction, every toggle inline and comments everywhere. `_build_options()` in `02-breakouts/_shared/agent_base.py` is meant to be used. It takes any config module, validates it and translates categories to tool names.

Unifying them would either clutter the teaching version with generality or clutter the breakout version with workshop-specific comments. For a teaching repository, two implementations of one pattern is the chosen trade-off.